**Showing the customer a PIN to give the agent**

A customer asking for co-browsing help has a PIN to pass on to the support agent. The Zoom plugin's Form Completion Assistant quick start (Anthropic's knowledge-work-plugins repository) displays it in a help widget that starts out hidden:

```html
<div id="help-widget" style="display:none;">
  <p>Share this PIN with your support agent:</p>
  <div id="pin-code"></div>
  <button id="end-session">End Assistance</button>
</div>
```

The value arrives as `payload.pincode`, and the widget is filled and revealed by a handler registered for the Zoom Cobrowse SDK session event `pincode_updated`.